The final line of Claude Code's output is ignored by the Claude Agent SDK for TypeScript if no newline follows it, a behavior that began in version 0.3.347. This matters to apps that supply their own way of starting the process. Every line, the last included, needs a terminating newline when it comes from a custom `spawnClaudeCodeProcess`.